A freelance web designer named Odile once shipped an empty folder to a client because her build appeared to finish and she never looked inside. She now wants her Claude Code shortcut to inspect what the build actually produced.

The output validation pattern in Anthropic's plugin-dev plugin, found in the command-development reference plugin-features-reference.md, checks results after execution:

```markdown
---
description: Build and validate output
allowed-tools: Bash(*)
---

Build: !`bash ${CLAUDE_PLUGIN_ROOT}/scripts/build.sh`

Validate output:
- Exit code: !`echo $?`
- Output exists: !`test -d dist && echo "✓" || echo "✗"`
- File count: !`find dist -type f | wc -l`

Report build status and any validation failures.
```

Each `` !` `` line executes bash, and `${CLAUDE_PLUGIN_ROOT}` stands for the plugin directory's absolute path. After the plugin's build script runs, the command looks at three things: the exit code, whether the `dist` directory exists, and how many files it holds. It finishes by reporting build status and any validation failures.